**Decision Guide: When a Zoom Customer Asks for "Recording"**

This guide follows the cloud recording note in the Zoom plugin for Claude, which is published in the GitHub repository anthropics/knowledge-work-plugins. The note is the file `partner-built/zoom-plugin/skills/video-sdk/linux/examples/cloud-recording.md`, one of the plugin's Linux examples for the Zoom Video SDK (software development kit).

**Which Zoom product is involved?** A Zoom Meeting and a Video SDK session need different answers, because the note says that Video SDK sessions have a different lifecycle from Meetings. It tells the reader to clarify this difference with customers.

**If the customer means a Meeting cloud recording,** the answer lies with the Meeting product. The note names Meeting product settings and REST APIs as the means by which those recordings are managed.

**If the customer is working in a Video SDK session,** the word "recording" deserves a second look. Some such requests, in the note's words, are actually "I want media output".

**Does the note apply?** It applies when the request says "recording" but the underlying need is media output or export behavior in a Video SDK session. Take a developer who is building on the Video SDK for Linux and asks how to record a session. Following the note, the reply would explain that settings and REST APIs manage cloud recordings for Meetings, point out that the session's lifecycle is different, and establish whether output or export of the session's media is the real goal.